64k tokens is a reasonable first output limit for Claude Opus 4.8 or Claude Opus 5 when the effort parameter, `output_config.effort` in the Messages API, is `xhigh` or `max`. The figure is a starting point to be tuned, not a fixed requirement. At those levels either model needs space for thinking and for acting through tool calls and subagents, and the request field that provides the space is `max_tokens`.